Someone about to send a drafted customer reply gets internal guidance along with it: why the approach was chosen, what to verify before sending, which risk factors apply, what follow-up is needed afterwards, and an escalation note if another person should review the response first. This material is not for the customer. It appears at the end of the output template of /draft-response, a skill in Anthropic's customer-support plugin, under the title "Notes for You (internal — do not send)".